`sandbox_egress_restricted` is an error code that the Set Plugin Installation Setting endpoint of the Claude Plugins API can return, with HTTP status 403. The code is the value of `error.details.error_code` in the response body. The endpoint, `POST /v1/organizations/plugins/{plugin_id}/installation_settings/{target}`, can also return the general HTTP errors of the Claude API. The Plugins API is available to Claude Enterprise organizations only.